**How to prepare an automated Zoom provisioning script**

These steps apply the best practices of "User and Meeting Creation Chain", a guide in the partner-built Zoom plugin of the anthropics/knowledge-work-plugins GitHub repository. They suit a script that creates Zoom users through the REST API and schedules a meeting for each one.

1. **Validate input before calling Zoom.** Check the email format early, ahead of any API call. The guide attributes a 400 Bad Request to invalid user data, and its fix for that error is to check the email format and the required fields.

2. **Cache the access token.** According to the guide, tokens are valid for 1 hour, and it recommends caching them. A script that provisions several users within that hour can reuse one token.

3. **Create users with the `autoCreate` action.** This action produces a pre-activated user, so the script does not have to wait for someone to complete email activation. The guide recommends it for automation for that reason.

4. **Handle rate limits.** A 429 Rate Limit response means that too many requests were sent. The guide's remedies are exponential backoff and batching operations.

5. **Implement rollback logic.** The chain has more than one step, and a later step such as meeting creation can fail after the user already exists. Rollback logic cleans up in that case.

6. **Log every operation.** The guide advises logging all operations because the records aid debugging and audit.

The chain also has prerequisites: a Zoom app with Server-to-Server OAuth (recommended) or OAuth, the scopes `user:write:admin` and `meeting:write:admin`, and admin privileges on the Zoom account.